**Why a parent-wide key returns only one organization's plugins**

Listing plugins with a Compliance Access Key that spans a whole Claude Enterprise parent organization does not produce a combined result. The Admin API's Plugins API answers each read for a single organization, and the default is whichever linked organization the key was created in. Covering several linked organizations therefore takes a separate call for each. To point a call elsewhere, supply the target's UUID or its ID beginning with `org_` in the `organization_id` query parameter.